A lab-instrument vendor serves its Go driver from `go.example.com`, with the code stored at `git.example.com`. A customer building a sample-tracking app wants her agent to fetch a fresh release that the public proxy has not cached.

A `limited` Claude Managed Agents (beta) sandbox needs two steps for a module outside Anthropic's well-known public hosts. The first is adding the module's host to `allowed_hosts`, along with any other host that stores its code. In the Python SDK:

```python
environment = client.beta.environments.create(
    name="sample-tracker",
    config={
        "type": "cloud",
        "networking": {
            "type": "limited",
            "allowed_hosts": ["go.example.com", "git.example.com"],
            "allow_package_managers": True,
        },
    },
)
```

The second happens in every session, where the agent runs this before fetching:

```bash
go env -w GOPRIVATE=go.example.com
```

Several hosts are separated with commas. `GOPRIVATE` stops Go from verifying the module against `sum.golang.org`, so she should use it only if she trusts the vendor's host.